Three hours into a refactoring session, a backend developer needs to find the moment when Claude introduced a function called `normalizeInvoice`. The name never came up in conversation. It exists only inside a file that Claude wrote and in a later edit, so he has been scrolling back through the session by eye.

Transcript search in Claude Code fits this need. The transcript is the record of the session, and Claude Code 2.1.327 (November 17, 2026) improved its search to find text in edits and written files.

On 2.1.327 or later, the developer searches the transcript for `normalizeInvoice`, and the search can match the name where it appears in the written file and in the edit. If it finds nothing there, `claude --version` tells him whether the installed version is older than that release.